While tidying configuration for a museum's exhibit-research agent, a developer finds a dated string, `task-budgets-2026-03-13`, in the Python SDK call and wonders whether it is leftover clutter. It is a beta header. Beta headers are how Claude Platform opens experimental features and new model capabilities to developers before they become part of the standard API. This one is required for task budgets, the beta Messages API feature that gives Claude an advisory token allowance for a full agentic loop. Because the agent sets a budget on Claude Opus 5.6, the header stays:

```python
with client.beta.messages.stream(
    model="claude-opus-5-6",
    max_tokens=128000,
    output_config={"task_budget": {"type": "tokens", "total": 64000}},
    messages=[{"role": "user", "content": "Research the provenance of these items."}],
    betas=["task-budgets-2026-03-13"],
) as stream:
    response = stream.get_final_message()
```